"It's AWS either way" was the assumption behind a film archive's plan to move its desktop tagging agent from Amazon Bedrock to Claude Platform on AWS while keeping Claude Fable 5.2 and the same `computer_20251124` tool entry.

The two platforms differ for computer use, the feature that lets Claude control a desktop. Claude Fable 5.2 and Claude Mythos 5.2 reject `computer_20251124` everywhere except Amazon Bedrock, so the entry stops working after the move. The older `computer_20250124` is no fallback, because both models reject it everywhere.

Wherever computer use is offered, both models take the computer toolset, and for Claude Fable 5.2 that includes Claude Platform on AWS. The archive's developer changes the `tools` entry to the toolset, which has no `name` or display dimensions and needs no beta header:

```json
{"type": "computer_toolset_20260801"}
```